**How to build a new template with the legal-response skill**

The `/legal-response` skill in Anthropic's Legal Productivity Plugin drafts replies to legal inquiries from templates. When a user wants a new template, Claude follows the skill's Template Creation Guide, which has six steps.

**Step 1: Define the use case.** Establish what type of inquiry the template addresses, how frequently it comes up, who the typical audience is and how urgent it typically is.

**Step 2: Identify required elements.** Work out what information every response must include, which regulatory requirements apply and which organizational policies govern this type of response.

**Step 3: Define variables.** Divide the content in two. Names, dates and specifics change with each use, whereas legal requirements and standard language stay the same. Give the changing parts clear names in double braces:

```
{{requester_name}}
{{response_deadline}}
{{matter_reference}}
```

**Step 4: Draft the template.** Use clear, professional language, and leave out unnecessary legal jargon when the audience is a business one. Put in every legally required element and a placeholder for all variable content. A template meant for email also gets a subject line template.

**Step 5: Define escalation triggers.** These are the conditions under which the template should be set aside. List the situations that should not use it and the characteristics showing that a matter needs individualized attention. The guide's instruction is "Be specific: vague triggers are not useful".

**Step 6: Add metadata.** Record the template name and category, the version number and last reviewed date, the author and approver, and a checklist of follow-up actions.

Claude then presents the finished template for review and suggests saving the approved version to local settings for future use.